**Worked example: a settings panel for a TypeScript Agent SDK session**

Suppose a desktop app built on the TypeScript Agent SDK needs a panel that shows session details and lets the user change a few of them. Everything comes from the `Query` object that `query()` returns. `Query` extends `AsyncGenerator<SDKMessage, void>`, so one part of the app iterates its messages while the panel calls its methods.

```typescript
import { query } from "@anthropic-ai/claude-agent-sdk";

type Session = ReturnType<typeof query>;

async function loadPanel(q: Session) {
  return {
    models: await q.supportedModels(),       // ModelInfo[]
    commands: await q.supportedCommands(),   // SlashCommand[]
    agents: await q.supportedAgents(),       // AgentInfo[]
    account: await q.accountInfo(),          // AccountInfo
    context: await q.getContextUsage({ detail: "summary" }),
    servers: await q.mcpServerStatus(),      // McpServerStatus[]
  };
}

async function resetPanel(q: Session, serverName: string) {
  await q.setModel("default");
  await q.toggleMcpServer(serverName, true);
  await q.reconnectMcpServer(serverName);
}
```

The `detail` option of `getContextUsage()` accepts `'summary'` or `'full'`. For startup data, `initializationResult()` returns the full initialization result, and `reinitialize()` fetches a fresh one from the running CLI.

Three configuration methods work only in streaming input mode: `setModel(model?)`, `setPermissionMode(mode)` and `applyFlagSettings(settings)`. The app must run in that mode for `resetPanel` to change the model. To persist a value for later sessions, `updateSettings(source, settings)` takes `'localSettings'` or `'userSettings'` as its source and requires SDK v0.3.257 or later. The panel skips `setMaxThinkingTokens(number | null)`, which is deprecated in favor of the `thinking` option.

The MCP (Model Context Protocol) tab could grow with `setMcpServers(servers)`, which takes a `Record<string, McpServerConfig>`, with `readMcpResource(serverName, uri)`, and with `setMcpPermissionModeOverride(serverName, mode)`. That last `mode` is `'default'`, `'auto'` or `null`, and the call resolves to `{ warning?: string }`.